**Q: I closed the Claude domain verification screen before copying the TXT string, and now the domain says Pending. How do I view it again?**

You can't. Once a domain is listed as Pending during Claude single sign-on setup (Team, Enterprise or Claude Console), the admin console no longer displays the TXT value. The way out is to remove the domain and add it again, which generates a new value. This time, copy the full string, the one starting with `anthropic-domain-verification-`, using the copy button and save it before leaving the setup screen. If an earlier value is already published in DNS, update the record with the new one, since the old value no longer matches.